A consultant building a freight-invoice reconciliation agent for a client wants to run the agent server on the client's own machines and receive alert emails from it. She looks for a way to get started and finds only a note about access.

Self-hosted Claude Managed Agents, the option in which you operate the server yourself, requires access. You request it by contacting your Anthropic account team, so that conversation comes before SMTP settings or risk detection alerts.

One case is worth checking first. If she belongs to a Claude Console organization that already has access, such as the client's, she can sign in to the Claude Console at https://platform.claude.com, switch to that organization, and reload the documentation page she was trying to read.